A quality engineer reviews an extraction and notices that a slot has no tolerance printed beside it, yet the form lists one. The drawing does have a block of default tolerances. He asks whether the skill guessed.

Under the intake form contract of the claude-for-manufacturing plugin, the shape that `customer-inquiry-intake` hands to `quote-build`, it did not. Each spec has a `reading_basis` field recording how its value was obtained, and the value `general_note` means the drawing's general tolerance note was applied to that feature. The contract says of this: "That is reading, not inferring."

There is a condition attached. The entry's `source_ref`, the pointer showing where a value came from, cites the note as well as the feature. The engineer can therefore check both places: the slot itself and the general note that supplied its tolerance.